Keiko manages a small research fund and has been asked to brief her board on a corner of AI that she has never followed. Individual papers will not help much yet. She first needs the overall shape of the field: what people are trying, who leads it and what might be tested next.

The Lacuna Research connector lets Claude map a research area. According to its Claude marketplace listing, such a map covers three things: the main lines of work, the leading authors and generated research hypotheses. The hypotheses are described as generated, so Keiko labels them that way in her briefing and keeps them apart from published findings.

After adding the connector, she names the area and asks Claude for a map of it. The connector's tools include `get_direction`, `get_direction_papers` and `get_hypothesis`.